The `Beta` prefix marks the twin of each Message Batch type in the Claude Go SDK. Message Batches are Messages API requests processed asynchronously, and a batch sent through `client.Beta.Messages.Batches` uses the prefixed types throughout. Three pairs matter at creation time, shown below with the standard type on the left and its beta replacement on the right.

```go
// MessageBatchNewParams              -> BetaMessageBatchNewParams
// MessageBatchNewParamsRequest       -> BetaMessageBatchNewParamsRequest
// MessageBatchNewParamsRequestParams -> BetaMessageBatchNewParamsRequestParams
```